**Opened through install A, continued through install B**

The first request of a session can come in through one cluster while a later request for the same session comes in through a different cluster or host. That is normal for a Claude Enterprise MCP tunnel with several installs of the tunnel stack, since delivery goes to any connected tunnel client. Before adding an install, confirm that every MCP server behind the tunnel accepts requests for sessions begun through another install.